**Which command fits the job? A guide to four commands in Claude Code 2.1.335**

Version 2.1.335 of Claude Code, Anthropic's agentic coding tool, added three of the commands below and improved the fourth. Choose by what you need to do.

**If your agent's harness code dates from older models,** run `/claude-api harness-audit`, which is new. It looks at loop limits, sub-agents, context management, injected reminders and session-start code, finds what was written for older models, and proposes its fixes as a diff.

**If the concern is the wording of instructions,** run `/claude-api prompt-audit`, the improved command. Since 2.1.335 it flags three more things: broad ask-first rules, always-delegate instructions, and "treat earlier answers as done" lines. Stop-early guidance that the model needs is kept.

**If you want a remote MCP server available as a claude.ai connector,** use `claude mcp add --web` from your terminal. Check your plan first, because the command is for paid plans.

**If you want to know which verification programs your claude.ai account is in,** type `/access`, also new. The Cyber Verification Program is one example of such a program.

The two audits both belong to `/claude-api` and differ in their target, with one examining harness code and the other examining prompts. The remaining two both involve claude.ai: `claude mcp add --web` adds a connector, while `/access` lets you view the account's programs.